Anthropic's agents do not merge code to production unchecked, Deputy CISO Jason Clinton wrote in his July 21, 2026 article. The company tiers its codebase by risk and makes deliberate decisions about which parts to automate, and entire codebases have strict human approval processes. Where Claude reviews and merges code, every approval is logged together with the signals and reasoning behind it, and humans review a risk-weighted sample.